Writing a runbook for a marathon's runner-update texter, an engineer wants the shortest correct sequence for fetching the identity token in code and reaching Claude with it.

This is the token provider setup for Workload Identity Federation with Idira Secure Workload Access (SWA). A provider is a function that fetches the JWT-SVID, a short-lived JWT carrying the workload's SPIFFE ID, from the SWA Agent. It needs a third-party SPIFFE library and isn't available in every language. The runbook has three steps:

1. Connect to the SWA Agent socket by setting `SPIFFE_ENDPOINT_SOCKET`.
2. Set `ANTHROPIC_FEDERATION_RULE_ID`, `ANTHROPIC_ORGANIZATION_ID`, `ANTHROPIC_SERVICE_ACCOUNT_ID`, and `ANTHROPIC_WORKSPACE_ID` on the workload.
3. Call the Claude API with the provider, from where the workload runs. A reply from Claude means the setup works.

Step one carries a warning: limit which processes can reach the socket. Any process able to fetch the workload's JWT-SVID can call the Claude API as that workload.